An operations lead at a bicycle distributor, Henrik, worries that a back-office assistant could keep looking things up forever on a vague question and never answer his staff. His developer also wants to know where on screen the written answer should go.

The turn loop in `merchant_agent_runtime`, part of Anthropic's `commerce-agents` repository, settles both points. The setting `max_tool_iterations` bounds the rounds: after that many, the last round runs without tools, so the model can no longer call anything in that turn. As for layout, the reply's text is the turn's last round, and it comes after the components and the chips that the portal renders. The developer should therefore expect text to arrive last. A model before 5.5 gets a different loop, in which the turn ends on its chips.